# Decision guide: rules, memory and review depth in Claude Code

Three changes in Claude Code 2.1.348 (December 15, 2026) affect where you write guidance for Claude and how much feedback you ask for.

**You have a rule that Claude must follow strictly.**
Put it in `CLAUDE.md`. Auto memory keeps a file named `MEMORY.md`, and the release stopped presenting that file to Claude as instructions to follow exactly. Move any strict rule that ended up in `MEMORY.md` over to `CLAUDE.md`.

**You want to confirm that a cloud session picked up your rules.**
Try `/memory`. The release added the command to some cloud sessions in Claude Code on the web, where it shows which `CLAUDE.md` files the session loaded. Not every cloud session has it.

**You want a review that concentrates on real bugs.**
Run `/code-review` with no flags. In the terminal and in the cloud, on Opus 5.5 and Fable below max effort, the command was changed to look for missed bugs and to hide minor findings.

**You want the hidden findings as well.**
Add one of the two flags that show them:

```text
/code-review --include-nits
/code-review --include-pre-existing
```

| Need | Use |
|---|---|
| Strict rule | `CLAUDE.md`, not `MEMORY.md` |
| See loaded `CLAUDE.md` files in some cloud sessions | `/memory` |
| Show findings that `/code-review` hides | `--include-nits` or `--include-pre-existing` |